The RavenDB plugin in the Claude marketplace is an MCP diagnostics server for RavenDB. Its listing gives it two defining properties: it is local, and it is read-only. Its purpose is diagnostics, so an AI agent uses it to examine a RavenDB cluster without changing anything in it. The listing's short description reads "Read-only MCP diagnostics server for RavenDB."